Speeding up application delivery from early discovery through to production go-live, with governance and best practices kept front and center, is the purpose claimed for one of the AI-powered application design tools in the Claude marketplace on claude.com. That tool is Pega Blueprint. The claim comes from its own marketplace listing, which sums the product up in the tagline "AI-speed application design, built on enterprise-grade best practices."